The environment key, in the claude-quickstarts Cloudflare Containers demo, is passed by the Worker into every container, because `ant beta:worker run` has no per-session credential. The agent runs arbitrary bash, so it can read the key. That key can claim the work of any session in the environment. In this variant the containers therefore protect Cloudflare's hosts and do not protect sessions from each other. The demo's README says to use it only when every session in the environment trusts every other.